**Suppose the migration is done and we're fully on Claude Platform on AWS. What will feel different from our old Anthropic organization week to week?**

Mostly two areas: billing and authentication, both of which are handled through AWS. Usage is billed through AWS Marketplace, requests authenticate with AWS credentials or with API keys from the AWS Console, and membership is managed in AWS IAM.

Everyday API usage on Claude Platform on AWS works the way it does on the first-party Claude API. The exception is the platform's documented feature limitations: some features differ and some aren't supported. Compare that list with what your applications use instead of assuming full parity.